**Who can see how the company uses Claude by default**

Hana, a chief of staff at a publishing house on Claude Enterprise, wants a picture of Claude adoption for a board meeting. She is a regular member, so she needs to know which colleague can produce it.

That picture comes from smart reports, which show how an organization uses Claude. By default, only Primary Owners, Owners, Admins, and custom roles with analytics view access can create and view them. Admins and owners can always run reports, so any of them can go to **Analytics > Smart reports** and run one for Hana.

If she needs to run reports herself without becoming an admin, delegated access is the alternative, though it covers only the groups, departments, or cost centers assigned to her. The top line of the **Who can run reports** screen, opened with **Manage access**, tells which roles can run reports.